ARIA, the factory maintenance system that won Best Use of Claude Managed Agents at Anthropic's Built with Opus 4.7 Claude Code hackathon, was by its builders' estimate about 80% written by Claude Code, counting raw lines. Idriss Benguezzou and Adam Hnaien made the domain logic and design decisions by hand. Idriss handled threshold evaluation, KB schema and anomaly detection because, he said, "you can't prompt your way to knowing what a maintenance technician actually looks at." Adam took on UX, visual language and ARIA's constellation concept.